A crossword-construction tool has two parts on Claude Mythos Preview: single calls that suggest clues, and an agent that fills entire grids. The developer wants to compare US-only processing with unrestricted processing for both parts and must decide which platform hosts the test.

The first-party Claude API is the one to use. Data residency, the control over where model inference runs, lists Claude Mythos Preview there alone. Claude Platform on AWS and Claude Models on Google Cloud (Anthropic managed) don't list that model.

On the Claude API, both parts are covered. Clue suggestions go through the Messages API, with `inference_geo` set to `"us"` or `"global"` on each `POST /v1/messages` request. The grid filler runs on Managed Agents, where `inference_geo` is pinned in the agent's model configuration and can be overridden at session creation.